**Container upload block for Skill input files**

A container upload block is the element of a Claude Messages API request that references a file for Agent Skills to work on. Agent Skills are folders of instructions, scripts and resources that run in the code execution environment. The block is the second half of a two-step process: the file is first uploaded with the Files API, and the Messages request then points to the uploaded file through the container upload block.